**One service calls Claude on Bedrock, another handles retries under different credentials. Can it use the token?**

*I'm new to this beta and just want to know who the token belongs to.*

Plan for the retry to come from the caller that got the refusal. Fallback credit, in beta on the Messages API, returns a `fallback_credit_token` with a refusal, and sending it on a retry to another model lowers that retry's caching cost. On Amazon Bedrock, including bedrock-runtime, the token is bound to your caller identity, because the platform has no workspaces. Claude Models on Google Cloud (Google managed) binds the token to the caller identity for the same reason. A token that fails returns a 400 error by default, unless you send `{"token": token, "mode": "best_effort"}` to accept the normal price.